**Q: I've only got a gap between classes. Am I right that the `/ramp` onboarding in the legal-clinic plugin is around twenty minutes, and that I can stop partway?**

Yes on both counts. The `/ramp` walkthrough in the legal-clinic plugin from Anthropic's anthropics/claude-for-legal repository takes about twenty minutes, and a student can pause it at any time. It runs in a set order. Part 1 covers the clinic's context from the handbook and is allotted 5 minutes. Part 2 goes through the plugin's commands in another 5 minutes. Part 3, the practice exercises, takes 8-10 minutes and includes a fake intake, a practice draft and a research roadmap. The walkthrough then turns to verification habits, the checks a student applies before relying on any output.